**I copied `/workspace` out of a self-hosted Claude Managed Agents session as a tar file. It came from our own deployment, so I can unpack it into my repo and run `git status`, can't I?**

Don't do that. An agent wrote those files, so treat them as untrusted. Begin by running `tar -tf` on the archive and checking that it lists the files that you expect. Then unpack it in an empty directory, which rules out your existing repository.

Avoid running `git` in that directory at all. The rule covers indirect use as well, so keep an editor or a shell prompt from running `git` there for you. These precautions apply to copies from both Kubernetes and Docker Compose deployments.